**We run `helm upgrade` a lot. Should I expect orphaned MCP tunnels piling up in the Claude Console over time?**

No, upgrades don't add tunnels. The setup component in the Anthropic Helm chart for MCP tunnels (Claude Platform, research preview) does run again during upgrades and during token rotation, which you trigger by incrementing `tunnel.tokenVersion`. On each re-run it picks up the tunnel ID already stored in the `mcp-tunnel` Secret and reuses it, and it never creates a second tunnel. This concerns programmatic-access installs, where an empty `tunnel.id` had the setup component create the tunnel and record its ID in that Secret. Always pass `--version` to `helm upgrade` so that you don't pull a newer chart unexpectedly.